Under each generated product blurb, a ceramics marketplace wants a small footer telling staff how much output Claude produced. The first version divided the character count by four, and the developer would rather show the real figure.

That figure comes with the response. When a request is streamed through the Claude API's Python SDK, `stream.get_final_message()` returns the full message, and its `usage.output_tokens` field holds the number of output tokens. Read it once the text has finished printing:

```python
with client.messages.stream(
    model="claude-opus-5-6",
    max_tokens=64000,
    messages=[{"role": "user", "content": "Write a blurb for a stoneware mug"}]
) as stream:
    for text in stream.text_stream:
        print(text, end="", flush=True)

    final_message = stream.get_final_message()
    print(f"Tokens used: {final_message.usage.output_tokens}")
```

The SDK assembles usage itself, so the footer needs neither an estimate nor a counter fed by individual events.